**When Claude requests three MCP tools in one response, I've been running the first and replying right away. Is that how the Ruby example handles it?**

It handles this differently. The Ruby client in the Model Context Protocol (MCP) "Build an MCP client" tutorial (docs version 2026-07-28) runs every tool call in each Claude response, then sends all of that turn's `tool_result` blocks in a single user message. Every `tool_use` needs a matching `tool_result`. Each result carries the `tool_use_id` of the request it answers and an `is_error` flag:

```ruby
{ type: "tool_result", tool_use_id: tool_use.id, content: result_text, is_error: is_error }
```

```ruby
messages << { role: "assistant", content: assistant_content(response) }
messages << { role: "user", content: tool_results }
```

The `assistant_content` helper replays Claude's turn. This cycle repeats until Claude answers without a tool call, up to `MAX_TOOL_TURNS` (10) times.